**Q: Migration checklist time. We use a self-hosted sandbox, scheduled deployments, OpenTelemetry spans and a few MCP servers with Claude Managed Agents. Does anything need work before we adopt async tools?**

The self-hosted sandbox has a prerequisite: update your sandbox worker first, and then it works with async tools. Scheduled deployments, OpenTelemetry spans and MCP servers are all supported in a session with async tools. So are permission policies, session budgets, subagents, advisors, workflow runs, defined outcomes and web fetch. "Supported" still comes with feature-specific rules, such as what happens at a budget's cap, when an outcome evaluation starts, and how long calls can stay open, so check the rules for each feature you rely on. All of this is part of the Managed Agents beta (header `managed-agents-2026-04-01`).